A workshop instructor ran the app-building agent yesterday and wants today's class to watch it start from nothing, with no leftover code or stored state from the earlier attempt.

In Anthropic's riv2025-long-horizon-coding-agent-demo, the archived re:Invent 2025 project that builds apps from GitHub issues, step 1 of the quick start for a new test is one command:

```bash
make reset
```

The project's CLAUDE.md says that it resets all state: it deletes the `agent-runtime` branch, clears SSM and empties S3. Since `agent-runtime` is the branch holding the app that the agent generated, the instructor should copy anything he wants to keep from yesterday's run before resetting. The later steps rebuild the image if code or prompts changed, then create the issue that triggers the agent.